To learn who a Model Context Protocol (MCP) server is, what it can do and which protocol versions it accepts, a client needs only a single request before it sends anything else. This step is a convenience for the client and not a requirement. In protocol version `2026-07-28`, identical `_meta` fields travel with every request, so a client can go straight to a method such as `tools/list` and deal with a version error if one arrives. Servers have no such choice, and all of them must implement the method, which is named `server/discover`.